**Q: As I understand it, an environment variable shouldn't win over a value that someone passed in code to the Anthropic TypeScript SDK. Is that the rule contributors follow?**

Yes, with one condition. The CLAUDE.md of anthropic-sdk-typescript says the environment never overrides a value the caller set on purpose, unless the caller asks it to. Two neighboring rules also concern how options behave and are described. An on/off option accepts both values, so that a caller can turn a client-level setting off for one request. And when an option has a default, its doc comment says what that default is.